Members of a gym chain ask an assistant to book classes, but the function that does it is called `alloc_slot_v2` and described as "Allocates a slot". The developer wonders whether to list exact function names in the prompt so that Claude can ask for them precisely.

With the regex variant of the Claude API's tool search tool (`tool_search_tool_regex_20251119`), Claude on supported models such as `claude-sonnet-5-5` uses broad patterns like `".*weather.*"`, not exact matches. The search covers names, descriptions, argument names and argument descriptions, so common keywords in a description make a tool easier to discover:

```json
{
  "name": "alloc_slot_v2",
  "description": "Book or reserve a spot in a gym class such as yoga or spin",
  "input_schema": { "type": "object" },
  "defer_loading": true
}
```

A pattern such as `".*book.*"` or `".*class.*"` now matches the description, and the function keeps its existing name.